**The right key, the wrong seller's ID**

An online crafts marketplace sends seller chats to Claude with a user profile per seller and runs nightly catalog jobs with none. Its investigation script reuses the first seller's profile ID for every flagged message it fetches, and only that seller's messages come back.

On Claude Platform, the beta Safety Cases API checks the `anthropic-user-profile-id` header message by message. This applies to keys that can read user-profile messages at all, which means some Enterprise Admin API keys in some organizations.

| Message being read | Header | What returns 404 |
| --- | --- | --- |
| Has a user profile | That profile's ID | No ID, or another profile's ID |
| Any other message | Left out | Sending an ID |

The script should send each seller chat's own profile ID and drop the header entirely when reading a catalog-job message.